**import-clients**

import-clients is one of the skills in the itinovo CRM plugin listed in the Claude marketplace. It imports a list of clients into itinovo, a CRM for travel agencies, tour operators and DMCs, from a spreadsheet, a CSV or another CRM's export. During the import it cleans names, countries and phone numbers, and it updates the clients already in itinovo instead of duplicating them.